A test session verifies an upgrade of self-hosted Claude Managed Agents: start one and ask the agent to run a command. A command that runs means clients may resume sending messages, and you can complete changes that were waiting on the upgrade, such as replacing exposed secrets. When the new release fails to start, or the command doesn't run, troubleshoot the upgrade. Roll it back if you can't fix the cause; a rollback might require restoring the backup, which loses everything written after it.